**A replaced agent still has work in progress**

Picture a code-review agent that has been superseded by a rewritten one while several of its sessions are still busy. In Claude Managed Agents, which is in beta, those sessions can finish even after the old configuration is closed to new use. Archiving produces this result: existing sessions keep going, fresh sessions can no longer point at the agent, and its configuration can no longer be edited. Check the agent ID first, because there is no way back from an archive. The Python method is `archive`:

```python
client.beta.agents.archive(agent.id)
```